**Effects of Anthropic's buying agent on customers and reps**

Anthropic's buying agent changed things on both sides of the sale, according to a September 30, 2026 article by Carl Johnson, a sales development leader at Anthropic. Many new self-serve Enterprise customers talked to the agent before buying, and the team found that those who did had a better understanding of what they were buying. The sales team, for its part, was able to focus the majority of its time and energy on educating customers earlier in their buying journey, having more live customer conversations and spending time in person at events.